**Reading a client name: what it tells you about the path to Claude**

The class that an SDK program instantiates identifies which cloud route carries its requests to Claude. Four names cover the routes described here, and three of them belong to AWS.

`AnthropicAWS` is the client for Claude Platform on AWS. `AnthropicBedrockMantle` is the client for Claude in Amazon Bedrock. `AnthropicBedrock` also goes through Amazon Bedrock, but by way of `bedrock-runtime`. Anthropic documents these three separately, so knowing that a program "runs on AWS" does not settle which instructions apply to it.

The two Bedrock names are the easiest to confuse, since they differ by one word. With `AnthropicBedrockMantle`, a model ID begins with `anthropic.`, and the auth paths, regions and feature availability are given at `https://platform.claude.com/docs/en/build-with-claude/claude-in-amazon-bedrock.md`. With `AnthropicBedrock`, the developer can call either a global endpoint or a regional one. That route does not support every feature, and both its model IDs and its list of unsupported features are published at `https://platform.claude.com/docs/en/build-with-claude/claude-on-amazon-bedrock-legacy.md`.

The fourth name, `AnthropicGoogleCloud`, belongs to Claude Models on Google Cloud (Anthropic managed). Its reference, `https://platform.claude.com/docs/en/build-with-claude/claude-models-on-google-cloud/anthropic-managed.md`, presents the client language by language, explains its credentials and settings, and names the features that are unsupported there.

A student reading unfamiliar code can therefore work in a fixed order: find the client class, match it to its route, and then check the model ID and the features in use against that route's own page. A model ID seen in an `AnthropicBedrock` program should be checked on the `bedrock-runtime` page, and one in an `AnthropicBedrockMantle` program on the Claude in Amazon Bedrock page.